**Why Code session commands run outside the sandbox on Ubuntu**

Commands in Code sessions can end up running unsandboxed in an offline install of Claude Desktop on third-party (3P) for two reasons. One is AppArmor, which on Ubuntu 24.04 or later can block the sandbox so that shell commands either fail or run outside it. The other is missing software, which `ls /usr/bin/bwrap /usr/bin/socat` reveals. When that listing lacks one of the two files, the packages to install are `bubblewrap` and `socat`.